Claude Code, Cowork, Claude Design, and Claude on web, desktop, and mobile together form the full Enterprise product, and staff of a US K-12 school or district can get it for free. What they actually see depends on their admins, who pick the enabled features, models, and connectors. Usage allowance matches what a teacher would have on an individual account in the same program. All of this comes with a school or district Claude for Teachers organization.